Tomás, a solo founder who writes his own code, has been told by a friend to look at a design reference service before he builds his scheduling tool. He wonders whether such a service is meant only for professional designers or also for someone like him.

The service is Mobbin, a platform of UI (user interface) and UX (user experience) design references for mobile apps, web apps and websites. According to its listing in the Claude marketplace, Mobbin serves millions of product builders and designers across the world. The listing names two audiences, and product builders are one of them, so a founder building his own product fits the description alongside designers. The stated purpose is to help these people design better digital experiences. The figure of millions comes from the listing itself, which gives no more exact number.